**Link your partner profile** is the card Anthropic's Verification Portal shows an end customer who has opened your enrollment link and logged in. It names your platform, the user profile's ID, the end customer's organization and when the invitation expires. **Link profile** accepts, and **Skip for now** continues to the portal without linking. After linking, the portal confirms with **Profile linked**, and the customer stays there to view and apply for available programs.